**Workload Identity Federation on the Claude Platform: Core Concepts**

Workload Identity Federation (WIF) is a way for software workloads to authenticate to the Claude Platform without a static API key. Anthropic announced its general availability on June 17, 2026. In place of static keys, WIF uses short-lived, scoped credentials that are issued at request time. As a result, there are no static Anthropic credentials to create, rotate or leak.

Three objects make up the mechanism.

- A *service account* is an identity on the Claude Platform that belongs to a workload. Anthropic introduced service accounts together with the general availability of WIF, so that each workload can have its own identity, roles and audit trail instead of a shared API key.
- A *federation rule* binds an external identity, meaning one that the workload holds outside the Claude Platform, to a service account.
- An *access token* is the short-lived credential that the Claude Platform issues to the workload.

The order of events is fixed. The federation rule comes first, because it establishes the binding. When the workload later requests access, the Claude Platform takes three steps:

1. It verifies the workload's signed OIDC token.
2. It matches the claims in that token against the organization's federation rules.
3. It issues a short-lived access token bounded by the roles of the service account.

Two limits therefore apply to the credential that a workload receives. It is limited in time, since it is short-lived, and it is limited in reach, since the service account's roles set its bounds.